**The four variables of LangChain's conversational XML prompt**

The Claude Cookbook's LangChain RAG agent tutorial (Python, published March 14, 2024, langchain 0.1.11) drives Claude with the LangChain hub prompt `hwchase17/xml-agent-convo`. Its template has four variables: `agent_scratchpad`, `chat_history`, `input` and `tools`. Each is filled from a different place.

`input` holds the text that the user typed.

`chat_history` fills the "Previous Conversation" part of the prompt. The downloaded prompt ships with this variable partially set to an empty string. The tutorial still maps it into the agent's inputs, since tool usage otherwise has no context of earlier interactions.

`tools` expects text, so the tool objects are flattened into one `tool_name: tool_description` line each. A short helper produces that string, and `prompt.partial` inserts it:

```python
def convert_tools(tools):
    return "\n".join([f"{tool.name}: {tool.description}" for tool in tools])

prompt.partial(tools=convert_tools(tools))
```

`agent_scratchpad` is passed around inside the agent logic and is not supplied by the user. It carries tool information, which has to be rendered as XML before the LLM can be given it. The intermediate steps arrive as pairs of an action (the tool and its input) and an observation (what the tool returned), and a second helper joins them into a single string:

```python
def convert_intermediate_steps(intermediate_steps):
    log = ""
    for action, observation in intermediate_steps:
        log += (
            f"<tool>{action.tool}</tool><tool_input>{action.tool_input}"
            f"</tool_input><observation>{observation}</observation>"
        )
    return log
```

At the end of the template, `{agent_scratchpad}` follows directly after the line `Question: {input}`.